`agent.thinking` is a progress signal in Claude Managed Agents, and previewing it yields timing information without any text. When a stream connection lists it in `event_deltas[]`, the opt-in for live previews, the stream emits one `event_start` meaning that thinking has started. No `event_delta` events follow, since those are produced only for `agent.message`, the other previewable type. The buffered `agent.thinking` event that concludes the preview is equally empty of thinking content, so there is nothing to read from either event.